**Re-read, add, swap: keeping every thread's entry**

Many fan-out threads write to one results file in Anthropic's orchestration mode example for the Claude API (Python), and each must keep what the others already saved. A writer therefore acquires a lock first and loads the current contents afresh before adding its own entry. The updated dictionary goes to a `.tmp` copy through `json.dump`, and the copy takes the original's place in one atomic step on both Windows and POSIX systems. The lock is `_journal_lock`, the swap is `os.replace`, and the helper that does all of it is `journaled`.

```python
_journal_lock = threading.Lock()

with _journal_lock:
    journal = _load_journal()
    journal[key] = result
    temp = f"{JOURNAL_PATH}.tmp"
    with open(temp, "w") as file:
        json.dump(journal, file)
    os.replace(temp, JOURNAL_PATH)
```